**Our company has a standard base image. Can the Managed Agents worker be layered onto it?**

Yes. The example Dockerfile for a Claude Managed Agents (beta) spawn-script sandbox starts from your own image, which must provide `/bin/bash`:

```dockerfile
FROM your-base-image
ARG ANT_VERSION=2.24.0
ARG TARGETARCH
RUN ARCH=$([ "$TARGETARCH" = "arm64" ] && echo arm64 || echo amd64) && \
    curl -fsSL "https://github.com/anthropics/anthropic-cli/releases/download/v${ANT_VERSION}/ant_${ANT_VERSION}_linux_${ARCH}.tar.gz" \
    | tar -xz -C /usr/local/bin ant
WORKDIR /workspace
VOLUME /workspace
ENTRYPOINT ["ant", "beta:worker", "run"]
```

The build uses `curl` only to download the `ant` CLI release, which is unpacked into `/usr/local/bin`. When `TARGETARCH` is `arm64`, it fetches the `arm64` build, and any other value gets `amd64`. The closing lines make `/workspace` the working directory and a volume, then start the worker when the container runs.